**Timeline: incident INC-371 as the oncall-kit weather routine reported it**

This fictional week comes from `examples/run1-webshop/weather-week.md` in anthropics/oncall-kit, the cycle log of a routine that reports checkout health at an invented web shop as a weather mood.

- **Tue 14:10.** The decline rate reached 1.9× baseline and was climbing, which rated `overcast`. A worsening mood posts immediately under gate 6, so the routine posted with the trigger "now overcast (was sunny)".
- **Tue 15:10.** INC-371, a card-declines incident, had been declared minutes earlier. The routine posted on the trigger "incident opened".
- **Tue 15:30.** The mood computed as `partly_cloudy`. Improvement needs a confirming cycle, so the result was held and nothing was posted.
- **Tue 15:50.** A second cycle confirmed the hold, and the post went out as "now partly_cloudy (was overcast)".
- **Wed 03:20.** The metrics fetch failed. The routine recorded `data_gaps=["metrics"]`, kept the mood at `partly_cloudy` and skipped, following rule 18: a missing signal is not a green signal.
- **Wed 09:40.** Decline-rate p90 remained elevated because Tuesday's spike was draining through the trailing window, although current-health signals were all green. The routine set `backlog_discount_applied=true` and capped the mood at `partly_cloudy`. Gate 6 fired on the flag flip, producing the post "elevated numbers are backlog, not live".
- **Thu 16:40.** The incident's resolution was posted: "INC-371 resolved (still partly_cloudy: checkout p95 backlog draining)".
- **Fri 09:00.** A "4h check-in" post went out because the dominant cause had changed and the last post would have misled a fresh reader.